Designing a small plugin for her team, Amara is unsure what belongs in the structured top part of a settings file and what belongs in the free text below it. The plugin-settings reference in the plugin-dev toolkit for Claude Code compares two plugins that divide their files differently.

The multi-agent-swarm plugin keeps agent coordination state in `.claude/multi-agent-swarm.local.md`. Its frontmatter, the YAML block between `---` lines, holds agent metadata, and its markdown body holds the task assignment.

The ralph-loop plugin keeps loop iteration state in `.claude/ralph-loop.local.md`. Its frontmatter holds the loop configuration, and its body holds the prompt that gets looped.

In both cases the fields that a script reads go in the frontmatter, while the longer prose, a task description or a prompt, goes in the body. Amara can split her own file along the same line.